**New here. I started writing a `while` loop to fetch page after page of my Message Batches in Python. Is there an easier way?**

There is. List methods in the Claude API return paginated results, but the Anthropic Python SDK handles the paging. A plain `for` loop goes through the items on all pages and fetches more pages as needed:

```python
from anthropic import Anthropic

client = Anthropic()

for batch in client.messages.batches.list(limit=20):
    print(batch.id)
```

With the async client, `AsyncAnthropic`, switch to `async for`:

```python
import asyncio
from anthropic import AsyncAnthropic

client = AsyncAnthropic()


async def main() -> None:
    async for batch in client.messages.batches.list(limit=20):
        print(batch.id)


asyncio.run(main())
```

Both loops continue across every page, so you don't need to track a cursor yourself.